**Briefing: "Measure twice, cut once" at Code w/ Claude 2026**

"Measure twice, cut once: Closing the gap between AI intent and execution" is the title of a session at Code w/ Claude 2026, listed on claude.com. Its description names two subjects and two safeguards for code quality.

*Subjects.* The session covers agent orchestration, meaning the coordination of AI agents' work, and team-wide collaborative planning. The planning is described as feeding into Claude Code: what a team works out together becomes input that Claude Code receives.

*Safeguards.* The description uses the word "guardrail" for a measure that protects code quality, and it places one at each end of the work:

1. Upfront, the input fed to Claude Code is improved.
2. Downstream, core code reviews act as the guardrail.

*How the parts fit.* The subjects and the first guardrail meet at the same point, which is the input to Claude Code. Planning across the team feeds into Claude Code, and improving what is fed in is the session's upfront form of quality control. Code review sits later in the sequence as a separate guardrail.

The published description reads in full: "Agent orchestration and team-wide collaborative planning that feeds into Claude Code. Improves input fed to Claude Code as code quality guardrail upfront; core code reviews as guardrail downstream."